A Go service behind a managed-firewall product asks customers to tick boxes saying which Anthropic programs they have. The answers drift out of date, and the developer wants the information from Anthropic directly.

Claude Platform reports it on the user profile, the record that identifies each end customer's traffic. Retrieve the user profile and read `programs`, which holds one key per program. The Go and C# SDKs capitalize these names:

| API name | Go and C# SDK name |
|---|---|
| `programs` | `Programs` |
| `cyber` | `Cyber` |
| `efs` (Enterprise Frontier Safeguards) | `Efs` |

The Go service therefore reads `Programs` and then `Cyber` or `Efs`. Each value is either `null`, meaning Anthropic has no status to report, or an object whose `status` is `active` when the program applies to that user profile.